**The "Code" tab in Claude Desktop**

The "Code" tab in the Claude Desktop app gives access to Claude Code with no separate installation. Two steps are involved: sign in to Claude Desktop with a paid Claude plan, then open the "Code" tab. Because there is nothing to install, Claude Desktop is also the quickest way to get unblocked when a terminal installation of Claude Code is causing trouble.